Dana maintains two very different repositories: the billing service, where she wants close scrutiny, and an internal documentation site, where a light pass is enough. She also wants a say in which kinds of issue an automated reviewer raises.

Code Review, the bug-finding agent in Anthropic's Claude Ship, has a control for each wish. The first is the review level. There are three levels, quick, standard and deep, and they are set by repo. Dana can put the billing service on deep and the documentation site on quick.

The second control is a file named `REVIEW.md`, which teams use to tune what gets flagged. The level is her choice of quick, standard or deep for a given repo, while `REVIEW.md` is where she adjusts what Code Review flags in pull requests.